Tomasz, a backend developer at a logistics firm, watched an example project in which one codebase both offered tools and connected to them. He began planning the same two halves for his own shipment-tracking assistant and worried that the work had just doubled.

He probably needs only one half. In Model Context Protocol (MCP) projects, a developer normally implements either an MCP client or an MCP server, not both. The client is the part that lets an application communicate with a server and use its functionality; the server is the side whose tools get listed and called. The Claude Academy course on Claude with Google Cloud's Vertex AI builds both in a single project only so learners can see how they work together. If Tomasz's assistant needs to use an existing MCP server's tools, the client is the piece he writes.